More than 150 years of authoritative content and the expertise of 3,000+ subject matter experts needed to become easier for users to discover, without loosening strict accuracy and reliability requirements. That was the need Thomson Reuters set out to meet with an AI solution, according to Anthropic's case study. The AI features that now carry this expertise to Thomson Reuters' users are powered by Claude.